**No way to skip the approval prompt at work**

On her personal Pro plan, a recruiter told Claude to stop asking before sending emails. Her employer's Team plan doesn't offer that choice.

The choice is Always allow, which lets Claude use a tool without asking first. On Team and Enterprise plans, users can't pick it for 11 tools of the Microsoft 365 connector: `outlook_send_mail`, `outlook_forward_mail`, `outlook_send_draft`, `outlook_create_event`, `outlook_update_event`, `outlook_delete_event`, `outlook_respond_to_event`, `outlook_set_vacation`, `teams_send_chat_message`, `teams_send_channel_message` and `teams_reply_channel_message`.

Two exceptions exist. An admin can set the tool to Always allow on or after November 9, 2026, or the organization first added the connector after that date. Neither exception applies to organizations that have enabled HIPAA. On Free, Pro, Max and Ultra plans, users can choose Always allow for these tools.